# Review notes on a draft Claude Enterprise rollout plan

These notes respond to five proposals in a draft plan for groups (named sets of members) and roles (the permission sets attached to them).

**"Build one set of groups for Cowork and another for Claude Code."** Merge them. Claude Enterprise uses a single group structure for every surface in the contract, and a group's role applies across those surfaces, so grants aren't remade per product.

**"Turn on a connector for everyone except contractors by editing individual members."** Nearly every control, including surfaces, connectors, governance and caps, is configured for a group. Only a handful of settings are organization-wide ceilings. A subset like this one likely signals that the organization needs another group.

**"Tier all groups by risk."** This pattern uses a few groups that cut across departments by how sensitive the work is. It fits when a regulated function needs at least one control, usually connectors, governance or visibility, tighter than its parent department. The draft names no such function and wants caps to vary by department. Under risk tiers, an everyday departmental control like that has no group shaped for it.

**"An Admin will edit caps and review billing."** Both tasks require Owner or above, since an Admin manages members but not billing. An Owner is sufficient, as the only admin action an Owner lacks is granting or removing the Primary Owner role.

**"Launch now and revise the identity provider mapping later."** The group structure is low stakes to revise: groups can be added, renamed or given a different role. The mapping, the rule that membership in an identity provider group grants a Claude role, needs more care. Once it is live, a change alters access for everyone it covers, and reversing that takes a second mass change.